To restore subscriptions on an MCP server that has lost them, a client subscribes again from its own records, because the client owns the canonical list. One consequence is that a server cannot "list all subscriptions" short of enumerating per principal. How long the server's own state lasts depends on the mode: one request for poll, one connection for push, and the time-to-live (TTL) that the server granted for webhook. This is the subscription durability model of the Events Extension, SEP-3415 (created 2026-10-05, Final).